**`mcp_servers` on `SDKSystemMessage`**

`mcp_servers` is a required array on `SDKSystemMessage`, the system initialization message in the TypeScript Agent SDK, with entries describing MCP servers. Every entry carries a `name` and a `status`, both strings. A third property, `source`, is optional and says where the server's definition came from. Its values match those of `source` on the `McpServerStatus` type, and it requires Agent SDK v0.3.274 or later.

```typescript
mcp_servers: {
  name: string;
  status: string;
  source?: string;
}[];
```